In "How people are using Claude Cowork," Anthropic reported that every category beyond the eight largest made up less than 4% of its May 2026 data set of sampled Cowork sessions. Among these smaller categories, the article named personal assistance at 3.8%, education at 2.4% and meeting intelligence at 1.8%. The full taxonomy contained 20 categories of work.